Web, desktop, and mobile are the three platforms where people on any paid Claude plan can get Anthropic's shared brainstorming board for teams and Claude. The Claude changelog states this coverage as "all paid plans" in its November 10, 2026 entry, though on Enterprise an admin must turn the feature on first. That board is Claude Whiteboards, released as a beta.